**Q: Does Anthropic's knowledge-work plugin collection have anything for building a bot that sits in Zoom meetings?**

Yes. The partner-built Zoom plugin in Anthropic's `anthropics/knowledge-work-plugins` GitHub repository includes a slash workflow called `/build-zoom-bot`. Its file lives at `partner-built/zoom-plugin/skills/build-zoom-bot/SKILL.md`, and its purpose is building a Zoom meeting bot, a recorder, or a real-time media workflow. The Zoom plugin implements its slash workflows as skills under its `skills/` directory, and its README describes this one as "Build bots, recorders, and real-time meeting processors." The plugin as a whole is a Claude plugin for planning, building, and debugging Zoom integrations, and it is installed as a local Claude plugin.